**Recording an email as a HubSpot CRM record**

When an email is stored in HubSpot's CRM, its content has separate properties for text and for HTML: `hs_email_text` and `hs_email_html`. The subject goes in `hs_email_subject`, while `hs_email_direction` and `hs_email_status` hold direction and status, and `hs_timestamp` has to be supplied on create. These six are the key properties of the `emails` object in the endpoint reference of the `hubspot` plugin in anthropics/claude-tag-plugins.

```
POST /crm/v3/objects/emails
{"properties": {"hs_email_subject": "Pricing details", "hs_email_text": "Details attached.", "hs_timestamp": "2025-04-01T16:00:00Z"}}
```